**How to reduce output tokens on the Claude API**

Output tokens come from the visible response and from thinking, the reasoning Claude does before answering. Each has its own control, so begin by deciding which one is too long.

1. **Shorten the visible response through the prompt.** State the exact output shape you want, ideally with an example. For a ticket classifier, that might read: "Reply with one line containing the category and a one-sentence reason, for example: Billing - the customer was charged twice."

2. **Give the model a way to stop early.** A stop sequence is a string that ends generation when the model emits it. Register a sentinel such as `<CANNOT_REVIEW>` as a stop sequence and tell the model to emit it when it cannot proceed. The response then ends there, and no tokens go to an explanation of the problem.

3. **Shorten reasoning with effort.** The effort parameter (`output_config.effort`, on models that expose it) is the control for reasoning length, while `max_tokens` is not. On models where thinking is always on, effort is the main control over thinking spend. Lower effort trades capability for cost, so test the change against your evaluation.

4. **Check before touching `thinking`.** Turning thinking off looks like a quick saving, but some current Claude models reject a disabled or budgeted `thinking` configuration with a 400 error. Confirm what the target model accepts before making any change to that setting.